**`archive` plugin source: default version**

In Claude Code, `archive` is a `source` type for a plugin's marketplace entry. If no `version` field is set in the plugin's manifest or in the entry, the plugin's version is a SHA-256 digest shortened to 12 characters. Claude Code takes the digest from the `sha256` pin in the marketplace entry when there is one. Without a pin, it uses the digest of the downloaded file.